**Q: My manager thinks every company that calls Claude has to set up user profiles now. We only use Claude for an internal tool. Is that true?**

No. If your own company is the only one using Claude, user profiles aren't needed. A user profile is an opaque ID that identifies one end customer on requests to Claude, and the feature was designed for platforms that put Claude into a product or service offered to people outside their company. For those platforms, profiles are mandatory in certain cases, one of which is when Anthropic has told the platform to use them. An internal tool used only by your staff falls outside that design.